Between service calls, a plumber named Reggie reads messages on his phone in the van. When someone proposes an ad change, he needs to see the cost and decide in a glance.

The Change Playbook of the ad-manager skill, part of Anthropic's small-business plugin, tells Claude to present every proposed ad change in one fixed shape called the approval block. Dollars come first, and the owner should be able to decide without scrolling:

```
Change:      <what, named exactly as it appears in the ad account>
Costs today: <$ per month at current settings>
After:       <$ per month after the change>
Net:         <$ change per month, plus the expected effect on results>
Reversible:  <Yes or No, and how>
Proceed?
```

For Reggie, the block names the item exactly as his ad account does, shows monthly cost before and after, states the expected effect on results, says whether and how the change can be undone, and ends by asking him to proceed.